**Do I have to resend `subagents` when I only edit `workflows`?**

You don't, provided the agent's saved delegation block and the block in your update share one particular type. In the Claude Managed Agents beta (header `managed-agents-2026-04-01`), whatever you leave out of such an update stays as stored, including fields nested in `subagents` or `workflows`. Adding one agent to `predefined_agents` works differently, because the list you send takes the place of the old one, so it has to name every agent you want to keep. The type that gives the `multiagent` field this merging behavior is `multiagent_20261001`, on both sides.